**Brand Voice plugin: privacy constraints during guideline generation**

The guideline-generation skill in Tribe AI's Brand Voice plugin sets three privacy constraints and tells Claude to enforce them "throughout the entire generation workflow, not only at output time":

- Redact customer names and contact information from all examples.
- Anonymize company names in transcript excerpts if requested.
- Flag any sensitive information detected during processing.

Of the three, only the anonymization of company names depends on a request.